Some regulatory notices create no compliance obligation yet still matter, because they show where a regulator is heading and come with a real deadline for comments. Until a rule actually issues, nothing in the law changes and compliance impact stays at zero. The Advance Notice of Proposed Rulemaking (ANPR) and the Request for Information (RFI) fall in this pre-rule group. Anthropic's reg-feed-watcher skill, in the regulatory-legal plugin of the claude-for-legal GitHub repository, therefore treats them as worth reviewing for strategy rather than compliance.